**Q: For search optimization work, I believe the marketing plugin includes Ahrefs and Similarweb, and Semrush is just an alternative. True?**

True. The marketing plugin in Anthropic's GitHub repository anthropics/knowledge-work-plugins includes two MCP servers in its SEO category, Ahrefs and Similarweb. Semrush is listed as another option, and so is Moz. The category's placeholder in the plugin files is `~~SEO`, which stands for whatever SEO tool the user connects, and any MCP server in the category works. Semrush also appears elsewhere in the plugin's `CONNECTORS.md`: it is one of the other options for the Marketing analytics category, `~~marketing analytics`.